A marketing team sorts customer reviews into positive and negative with a model, and the team lead's only measure of quality is that the labels "look about right." Her director asks for a number and a goal.

The Claude documentation used in the Claude Cookbook guide "Retrieval augmented generation" (July 2, 2024) covered this case. It said a sentiment analysis model should be evaluated with quantitative metrics, such as F1 score, and that specific targets for those metrics should come from industry benchmarks and prior experiments.

For the team lead, that means two steps. First, she picks a quantitative metric like F1 score and measures the model with it. Second, she sets the target by looking at benchmarks in her industry and at results from earlier experiments, so that the goal she reports to her director has a stated basis.